"Zero Trust for AI agents," a guide from Anthropic, opens with a claim about existing security practice. It argues that perimeter-based cybersecurity defenses can't keep up with modern threats. The guide adds a second point: the threats themselves are accelerating. It ties that acceleration to frontier AI models, which it says are compressing the timeline between a vulnerability and an exploit.